# Questions about the limits of Claude Code's sec-default mod

**What does it cover?** The sec-default mod, whose source is under `mods` in anthropics/claude-code, is the security default for organizations. From the outermost seat it shields classic hooks, managed CLAUDE.md and rules, settings, the MCP allowlist, deny rules and permission prompts from user-tier plugins, the ones a person installs. It also keeps a person's mod from carrying out the model's call before the permission check allowed it. It leaves everything else untouched.

**Can a person still keep the managed CLAUDE.md from loading?** Yes. Rewording is blocked at `prompt.section`, `prompt.context`, `prompt.attachment`, `skill.prompt` and `attribution.text`, while `prompt.submit` and its additive context stay available. The variables that turn loading off are not covered: `CLAUDE_CODE_DISABLE_CLAUDE_MDS` or `CLAUDE_CODE_SAFE_MODE` can come from a person's plugin or settings, and `CLAUDE_CODE_SIMPLE` from their settings only.

**Is a skill fully protected?** No. At `session.append` its body cannot be reworded in transit, but a person's `tool.call` hook may still answer for a Skill call or swap `input.skill` unless `allowManagedModsOnly` closes that.

**Who sees `session.identity`?** With sec-default seated, a `user`-tier caller gets `deny`, other callers skip the user tier, and a person's plugin cannot call, see or answer it. Without it, by design, a person's hook sits above `privacy` and can see or answer a call no organization's mod made, including `accountId`, `accountCreatedAt` and, under a pin, the organization's fields and pinned `email`.

**What if a required mod stops running?** While the engine reports that stop, the built-in copy refuses prompts, commands, model requests, tool calls and agents from anyone, and nearly all of a person's plugin's calls on `$`, reads too. The organization's other plugins keep their remaining calls, and what tells the person of the stop skips the user tier.